Noah tinkers with his setup and has added several extras to Claude Code. On a Saturday he tries having Claude script a batch of edits to his open-source library, and the session says `it doesn't yet work with the plugin`. A friend sees `it doesn't yet work with an installed mod`.

Both reasons come from Code Mode, the experimental feature in which Claude writes JavaScript that makes several tool calls in one step. Updating Claude Code to meet Code Mode's mods requirement is the first option for both.

To stay on the current version, each of them runs `/plugin`. Noah disables each plugin that the reason names, and his friend disables each mod she installed. If Noah's organization turned on one of the named plugins, he asks his administrator to turn it off. They then start new sessions.